**Q: I run an engineering org and keep hearing "timeline compression" in connection with coding agents. What is Anthropic actually forecasting there, and for whom?**

Trend 6 of Anthropic's 2026 Agentic Coding Trends Report forecasts timeline compression, meaning shorter development schedules, for organizations that "intelligently integrate agents into their software development lifecycle." That condition is part of the claim, so the forecast applies to organizations that integrate agents well. According to the report, the shorter timelines have two effects. They change which projects are viable, and they change how quickly companies can respond to market opportunities. The forecast sits under the heading "Productivity gains reshape software development economics."